**Sorting accounts for an elevator-inspection tool**

An elevator-inspection reporting vendor has three AWS accounts calling Claude on Amazon Bedrock. One mixes all customers with staff experiments, one serves customers with Enterprise Frontier Safeguards, and one is new and empty. Which should carry requests that aren't stored?

Zero data retention (ZDR) on Amazon Bedrock applies to a whole AWS account. Once opted in, it covers everything the account sends to the models in AWS's program, so that account should end up with eligible end customers only.

The new account fits. The Enterprise Frontier Safeguards account is ruled out, because an account already serving end customers that way isn't a candidate. The mixed account can stay un-opted and keep ineligible customers and the vendor's own usage.

One check remains: AWS's program might not include every model that the vendor's terms cover, so the team verifies its models before setting the retention mode.